Creating a certificate for a tunnel, listing a tunnel's certificates, getting one of them and archiving one are four operations in the Claude API that are all marked deprecated. They appear in the beta organization part of the API reference, beneath MCP tunnels, and together they make up the endpoint group named Tunnel Certificates.